**`"ask"` in `toolPolicy` for prompt-free read-only tools**

The `"ask"` value in a `managedMcpServers` entry's `toolPolicy` restores approval for read-only tools that Claude Desktop on 3P (20.3155.0 or later) would otherwise run unprompted. An administrator applies it before devices update, either to a tool by name or to `"*"` for all of that server's tools.

```json
"toolPolicy": {
  "sharepoint_search": "ask"
}
```

Claude then asks in Auto mode as well. Users can't approve the tool for later runs of a scheduled task, which means each run that calls it waits for the user.